**How the Claude apps gateway clears old rows from Postgres**

Two background jobs remove expired data from the Claude apps gateway's PostgreSQL database. Once an hour, a sweep applies the retention windows to the spend tables. Far more often, on a 30-second loop, the gateway expires rows that have outlived their per-row time to live (TTL). Those rows are rate-limit counters and device grants, the latter lasting 10 minutes, and they live in the table named `kv`.